When a TikTok campaign underperforms, the cause may lie in measurement, in delivery, in the creative or in conversion. Telling those four possible bottlenecks apart, as part of an audit of campaign performance, is the task of a read-only skill in the Claude marketplace plugin TikTok Ads Optimizer - Automations.app. That skill is called tiktok-ads-account-audit.